Mei wants her translation server's listing to cover every patch release at once, so she types `^1.2.3` as its release number. The MCP Registry, which is in preview and lists Model Context Protocol (MCP) servers, prohibits this. As a way of preventing errors, it disallows any version string in `server.json` that appears to describe a range of versions. The prohibited forms include these:

- `^1.2.3` and `~1.2.3`
- `>=1.2.3`, `<=1.2.3`, `>1.2.3` and `<1.2.3`
- `1.x` and `1.2.*`
- `1 - 2`
- `1.2 || 1.3`

Mei should instead write one concrete version, such as `"version": "1.2.3"`, and give each later publication its own unique string.